**Q: Which models does our cloud account have to serve before the Claude Security action will work? We don't have Fable enabled yet.**

A cloud provider account running the Claude Security Plugin's GitHub Action must serve three models. Claude Fable 5.2 runs the scan, unless the `model` input names another model. Claude Sonnet 5 is the one set through `default_sonnet_model`, and Claude Opus 4.8 is the one set through `default_opus_model`. You can start without Fable by setting `model:` to the same value as `default_opus_model`. On Google Cloud, where the sample value is `claude-opus-4-8`, the inputs would read:

```yaml
          model: claude-opus-4-8
          default_sonnet_model: claude-sonnet-5
          default_opus_model: claude-opus-4-8
```